**`/v1/messages` with `thread`: the data terms attached**

`/v1/messages` with `thread` is the applicable endpoint for the data handling terms of message threads, a beta Claude Platform feature that stores a conversation on the server briefly. A request of this form falls under three terms:

- It is not eligible for zero data retention (ZDR).
- It is not HIPAA eligible.
- The thread's contents are deleted no more than 1 hour after the thread's last use.

Including `thread` in the Messages API request is what brings these terms into play.